`/ip-legal:takedown`, the DMCA takedown skill in Anthropic's claude-for-legal repository, loads its context from the ip-legal plugin's practice profile file:

```
~/.claude/plugins/config/claude-for-legal/ip-legal/CLAUDE.md
```

It reads four places in that file. `## IP practice profile` supplies copyright registrations, if there are any. Under `## Enforcement posture` it takes the `Approval matrix → DMCA takedown (ordinary)` row. `## Outputs` gives the work-product header and role, and `## Who's using this` tells it whether the user is a lawyer or a non-lawyer.